# Design note: connection variables for Claude Code gateway deployments

A gateway deployment has environment variables in two places: where Claude Code makes streaming requests, and on a Claude apps gateway host that opens outbound connections.

**Streaming through a gateway.** The byte-level streaming idle watchdog closes a stalled connection. It needs no setup when the gateway is reached through `ANTHROPIC_BASE_URL` or `ANTHROPIC_AWS_BASE_URL`, because streaming responses on those connections are covered by default, as are direct Anthropic API and Claude Platform on AWS connections. `CLAUDE_ENABLE_BYTE_WATCHDOG` overrides the default: `1` forces the watchdog on and `0` forces it off.

The value `0` has a side effect. It also removes the first-byte deadline, the time allowed for the first response byte of a streaming request, on connections where that deadline runs. To adjust the deadline and keep the watchdog, leave the switch alone and set `CLAUDE_STREAM_FIRST_BYTE_TIMEOUT_MS` in milliseconds. Claude Code clamps and extends the number, and it applies only where the deadline runs.

**Outbound TLS from a Claude apps gateway host.** In Claude Code v2.1.348 or later, `CLAUDE_GATEWAY_KEY_EXCHANGES` lists the TLS key exchanges that the gateway offers when it connects out. Names are separated by colons, with the preferred one first:

```bash
export CLAUDE_GATEWAY_KEY_EXCHANGES="X25519MLKEM768:P-384:P-256:X25519"
```

Three consequences shape the choice of list:

1. A server that accepts none of the listed exchanges refuses the connection.
2. A name the gateway doesn't recognize prevents the gateway from starting.
3. Postgres connections apply the list only under `sslmode=verify-ca` or `sslmode=verify-full`.